A conversation designer at a bank is mapping which steps of a customer chat a language model could take over. Coinbase's customer support chatbot gives her a worked breakdown. Anthropic's case study on the cryptocurrency exchange describes the chatbot as an agentic system that uses Claude for three jobs: query rephrasing, response generation, and output styling. In plain terms, Claude rewords the customer's question, writes the answer, and shapes how the answer is presented. The system also has robust financial compliance guardrails. According to Anthropic, the chatbot has increased automation at Coinbase, resolving more inquiries without human intervention. It is one of three key systems into which Coinbase integrated Claude, alongside an agent assist tool and help center search.